**Q: `events list` versus `events stream` in the `ant` CLI: when do I use which?**

It depends on whether you are watching a Claude Managed Agents session in progress or reading its messages afterward. For live viewing, stream it:

```bash
ant beta:sessions:events stream \
  --session-id session_01JZCh78XvmxJjiXVy3oSi7K --format jsonl
```

Each event is written to stdout as it arrives, so you follow the session while it runs. `ant beta:sessions:events list` serves the other case: once the agent has replied, it lists the session's messages. Both commands take the session's `id`, returned by `ant beta:sessions create`, in `--session-id`.